**Worked example: what a viewer sees in a shared budgeting chat**

Dana, on Claude's Pro plan, plans a monthly budget in a chat. Claude uses the accounts she linked in Personal Finance, quotes figures from them, and makes a spending chart. She also attaches a file of notes. On Monday she shares the chat with her brother through a public link, an address that shows a snapshot of the chat to anyone who has it. Public links are offered on Free, Pro, Max, and Ultra plans.

On Tuesday she asks Claude two more questions in the same chat. Her brother opens the link on Wednesday.

| Item | Visible through the link? |
|---|---|
| Messages up to Monday's share | Yes |
| Account figures in Dana's messages and Claude's responses | Yes |
| The chart Claude made, with its figures | Yes |
| The attached file of notes | No |
| Tuesday's messages | No, unless Dana updates the snapshot |

The snapshot is fixed at the moment of sharing, which is why Tuesday's messages stay private. Attachments are not part of it. Figures from linked accounts are, including those in a chart or artifact that Claude produced.

Once her brother has read it, Dana ends access. She can set the chat to Private in the "Share" menu or use Settings > Privacy under Shared chats, at any time. The link stops working right away, but only on claude.ai: a screenshot her brother already took is not removed.